How often Claude stops to request approval in VS Code is something you can change from the chat panel. Look at the bottom of the prompt box in the Claude Code extension, where the name of the active mode is displayed, click it, and pick an option such as **Plan**, **Accept edits**, **Manual** or **Auto**. The setting you are changing there is called the permission mode.